**Q: We run the same C# web search code against Claude on Anthropic's API and on Vertex. One tool declaration for both, or do I branch?**

Branch, if you want dynamic filtering where it applies. In the Claude API C# SDK, `WebSearchTool20260318` is the web search variant with dynamic filtering, for Claude 4.6 and later models, Fable and Mythos included:

```csharp
new ToolUnion(new WebSearchTool20260318())
```

On Vertex, use `WebSearchTool20250305()` instead. The same substitution applies to models older than Claude 4.6 and to Foundry deployments hosted on Azure:

```csharp
new ToolUnion(new WebSearchTool20250305())
```

Web search is non-beta, so it uses `client.Messages.*` and the types in `Anthropic.Models.Messages`.